**Q: At what points in a session does the CoSens plugin for Claude run something?**

The CoSens plugin includes five hooks, each of which runs at a particular moment. `SessionStart` runs when a session starts, and `UserPromptSubmit` runs when a prompt is submitted. `PreToolUse` runs before a tool call. `PreCompact` runs before a conversation is compacted, and `Stop` runs when Claude finishes responding. These hooks appear in the plugin's Claude marketplace listing together with its Cosens connector, which connects to rsi.cosens.ai, and its four skills: document, recall, remember and workflow.